`workspace:developer` is an OAuth scope for Workload Identity Federation rules on Claude Platform. A token minted with it can call all non-administrative Claude API endpoints in the rule's workspace: Messages (streaming and token counting included), Models, Managed Agents and their sessions, Files, and Skills. That access matches what a workspace API key in the same workspace has.